# Questions from a Claude Code User with an Okta Email Mismatch Error

**The Claude Code CLI shows an email mismatch error while I authenticate. What does it point to?**
It is one symptom of an Okta SSO/SCIM email mismatch. SCIM provisioning created your seat under one value, and single sign-on (SSO) is presenting another. A related sign is the message "Check which account you're signed in to", which appears when the SSO callback shows an email different from the one you typed at login.

**Can this happen on my plan?**
It can if your organization is on a Claude Enterprise plan or is a Console organization, and it uses SCIM provisioning. On a Team plan the scenario does not apply, because Team plans don't include SCIM provisioning.

**My admin says the mapping is fixed. What should I run?**
Once the fix and any cleanup are complete, sign in again:

```bash
claude auth login --sso
```

If you belong to a Console organization, add the `--console` flag:

```bash
claude auth login --console --sso
```

Then confirm that the email matches your provisioned seat.

**How do I test browser login?**
Clear your browser cookies for claude.ai and log in through SSO. A working fix takes you directly to your organization's workspace with no error. Your admin can confirm from their side by checking that emails in the provisioning log follow the same format SSO sends.

**My email was updated and I still can't log in. What next?**
Clear cookies and retry, and ask your admin to look for a rogue free organization or a ghost account, meaning a seat originally provisioned under the incorrect email. If the problem persists, the next step is Claude Support.